A user mentions a spreadsheet while wanting only to talk about the data, and an Agent Skill activates anyway. Evaluators record that as a failure of triggering accuracy, the measure of whether a Skill switches on for relevant queries and stays off for others. A different defect appears when a Skill points Claude to files that are missing from its own directory. That problem falls under isolation behavior, the dimension that asks whether a Skill functions properly by itself.